**The four stages of a prompt-built knowledge graph**

A knowledge graph stores entities as nodes and typed relations as edges, so that a question spanning several documents becomes a traversal. The Claude Cookbook guide "Knowledge graph construction with Claude" builds one in Python with the Anthropic SDK, using prompts at every stage.

*Extraction* turns text into entities and subject–predicate–object triples. This once called for two trained systems, a named-entity recognition model and a relation classifier. In this pipeline `claude-haiku-5-5` handles both with one structured-output call for each document, and writing the Pydantic schema is all the "training" involved.

*Resolution* decides which names refer to the same thing. `claude-sonnet-5-5` groups surface forms while reading the descriptions gathered during extraction. That context let it map "Edwin Aldrin" to "Buzz Aldrin", a match that string similarity misses entirely.

*Summarization* builds profiles for hub nodes. `claude-sonnet-5-5` synthesizes each profile from all the documents that mention the entity, and it records structured time ranges along with key facts that can be traced.

*Querying* writes a subgraph out as text and gives it to `claude-sonnet-5-5` with this instruction: "Answer using only the knowledge graph below. Cite the specific edges that support your answer." Asked about locations tied to Apollo 11 people, the model cited edges such as `(Buzz Aldrin) --[walked on]--> (Moon)`. Answers to multi-hop questions are therefore grounded in the constructed graph and not in pretraining, and on a private corpus unknown to the model only the grounded answer works at all.

An evaluation harness in the `evaluation/` directory supports improvement over time. A developer revises the extraction prompt, reruns the scorer, and watches F1, the combined measure of precision and recall. Repeating that cycle is how the demonstration becomes a production system.